**Q: Leaving aside the describe, find and upsert tools, what else is in the Adobe Customer Journey Analytics plugin for Claude?**

Five tools remain on the plugin's Claude marketplace listing. Two stand alone under their own prefixes: `run_Report` and `search_Dimension_Items`. The other three share the `list_` prefix, and they are `list_Component_Usage`, `list_FrequentlyUsedWith` and `list_SimilarTo`. Naming varies within that group, since `list_Component_Usage` separates its words with underscores while the other two join them. These five belong to a total of 24 tools in the Adobe Customer Journey Analytics plugin.